**Q: In Chrome, sign-in from the Claude apps gateway's `/device` page gets blocked by a content security policy. Our Azure AD hands off to ADFS. Isn't the identity provider allowed automatically?**

Only its first host is. The `/device` page's `Content-Security-Policy: form-action` directive already allows `'self'` and the origin of the discovered `authorization_endpoint`. Chrome, however, enforces `form-action` against the entire redirect chain, so a second host needs its own entry. That applies to Azure AD federated to ADFS, hub-spoke Okta, and corporate SSO interceptors.

In the Claude apps gateway's `gateway.yaml`, list every origin the authorization request may redirect through under `oidc.form_action_origins`:

```yaml
oidc:
  form_action_origins:
    - https://adfs.example.com
```